**Timeline of a `/maker-setup` run**

The cwc-makers plugin, published in the anthropics/claude-plugins-official repository, includes a slash command called `/maker-setup` for onboarding a Code-with-Claude Makers Cardputer. The command gives Claude its instructions in a fixed order.

**Step 1: get the code.** Claude places https://github.com/moremas/build-with-claude in a `build-with-claude/` directory beneath the current working directory. On a machine where `git` is available, that means `git clone`, or `git pull` if the directory exists already. Machines without `git` get a tarball download instead.

**Step 2: run the onboarding.** Claude invokes `m5-onboard`, the plugin's provisioning skill, and follows it to run the script below from inside `build-with-claude/`.

```
onboard/scripts/onboard.py --apps buddy
```

The onboarding includes a prompt about the device's download-mode button, and Claude is told to surface that prompt to the user. According to the plugin's README, the button is on the back of the device and pressing it is the one physical step.

**Step 3: hand over.** After onboarding completes, Claude explains how to launch Claude Buddy, which the README lists as part of the installed app bundle along with Hello and Snake. Claude then asks the user what they want to build next. The command points to a second skill, `cardputer-buddy`, for iterating.

**Any time afterward: run it again.** The command notes that a later run of `/maker-setup` just downloads the repository again, which is about 500KB. For that reason it states that no update mechanism is needed.